**What's the proper smoke test after my pipeline adds a credential to a Claude Tag Bundle? Right now it just checks that no error came back.**

That check only tells you the credential was created. The Claude Tag API, a beta for Claude Enterprise organizations only, doesn't try the secret against the outside service, so a wrong key can still produce a successful response.

The real test happens in Slack. Give it about a minute after the create call, go to a channel where the Bundle is attached, and ask Claude to use the service. For a credential covering `billing.example.com`, you might ask Claude to look something up in the billing API and see whether the service accepts the request.